An on-call engineer at a media company inherits a transcription job built on Zoom AI Services Scribe. It goes live this afternoon, and he has only a few minutes to check it before launch or to start debugging if it misbehaves. The `scribe` skill in the partner-built Zoom plugin (anthropics/knowledge-work-plugins) includes a file for this under its Operations heading: `RUNBOOK.md`, described as a "5-minute preflight and debugging checklist." It sits alongside the skill's `SKILL.md` in `partner-built/zoom-plugin/skills/scribe/` and is also the last entry in the skill's quick links. The same checklist serves before submitting transcription requests and after something breaks. The quick links also list a separate troubleshooting file, `troubleshooting/common-drift-and-breaks.md`.